**`mcp-proxy`: the log to watch on the host you just added**

`mcp-proxy` writes the log entry that verifies a Docker Compose host newly added to a Claude Enterprise MCP tunnel. After `docker compose up -d`, check the host's connection. Then test the tunnel with a tool call, and repeat until the log on this particular host shows `request completed` with status `200` or `202`. Repeats can be needed because any connected tunnel client can receive a request.